Slash commands and menu options share a trait: a person selects them deliberately. In the Model Context Protocol (MCP), that kind of invocation by user choice belongs to one of the three server primitives, the building blocks that servers use to add context to language models. The 2026-07-28 MCP specification lists these two items as its illustrations of Prompts.